# Troubleshooting: "Cannot tell whether the resource exists"

**Applies to:** the Anthropic Terraform provider on the Claude API, when Terraform already manages service accounts, workspace service accounts or federation resources.

**Symptom.** `terraform plan`, `terraform apply` or `terraform destroy` stops with an error such as "Cannot tell whether the resource exists". The resources remain in Terraform state.

**Cause.** Service accounts, workspace service accounts, federation issuers, federation rules and federation rule workspaces all need a token with the `org:admin` OAuth scope. The API answers "not found" for these resources in two situations:

- The federation profile or login lacks `org:admin`.
- The login holds `org:admin`, but the person it belongs to has stopped being an organization admin.

Given that answer, Terraform has no way to know whether the resources still exist, so it halts.

**Narrowing it down.** An API key gets a clear refusal, not a "not found", so this error points toward a federation profile or a login. Tokens inherit their category. A token in `ANTHROPIC_AUTH_TOKEN` or in the provider block's `auth_token` counts as the credential it came from, and a token from the federation environment variables counts as a federation profile. The provider takes the first credential it finds, and `ANTHROPIC_AUTH_TOKEN` comes ahead of `ANTHROPIC_PROFILE` in that order.

**Fix.**

1. Find the provider block that manages the affected resources.
2. Give it a credential with `org:admin`: a federation rule with that scope, or a login made with `--scope org:admin`.
3. Confirm that the credential's user or service account has the admin organization role.
4. Run the same Terraform command again.

**What will not help.** Switching to an Admin API key or a workspace-scoped Developer API key fails, since neither is accepted for these five resource types.